The `awsCredentialExport` setting in Claude Code runs your command to obtain AWS credentials for Amazon Bedrock, and it accepts the printed JSON in two shapes: the output shape of `aws sts`, or the flat shape of `aws configure export-credentials`. Claude Code scopes the resulting credentials to its own Bedrock client. The setting doesn't hide your ambient AWS credentials, which remain visible to the shell commands Claude runs.